While setting up a museum audio-guide script generator on Google Cloud, a developer finds two snippets from colleagues. One writes the Claude Haiku 4.5 model name with an at sign before the date and the other with a hyphen. She assumes that one is a typo.

Neither is wrong. Claude Haiku 4.5 is offered on Google Cloud in two ways, and each offering has its own model ID:

- Claude Models on Google Cloud (Google managed) uses `claude-haiku-4-5@20251001`.
- Claude Models on Google Cloud (Anthropic managed) uses `claude-haiku-4-5-20251001`.

She should check which offering her project uses and pick the matching string. The Anthropic managed ID is identical to the model's ID on the Claude API, while the Google managed ID separates the date with `@`.